**Q: It works on my machine! Now I've got a whole team to set up. Do I have to repeat all of this on every computer running Claude Desktop on 3P? We use Claude Models on Google Cloud (Anthropic managed).**

You don't need to re-enter the connection settings by hand. Go back into the in-app configuration window (**Developer > Configure Third-Party Inference…**) on the machine that works and click **Export**. Deploy the file it produces to the other devices with MDM.

The authentication method still has to be in place on each device. For example, gcloud sign-in needs the gcloud CLI installed, and a credentials file must exist at the same absolute path everywhere.